`span.outcome_evaluation_start` is a session event in Claude Managed Agents (beta) that signals the grader has begun scoring an iteration of an outcome. The grader is the separate evaluator that compares the agent's artifact with the rubric. The payload includes `outcome_id`, which identifies the outcome, and `iteration`, which is 0-indexed, so the first iteration is numbered 0.